**The Claude Code sandbox and its list of outside commands**

Claude Code's sandbox limits which files and websites Claude's commands can reach. Some commands sit on a list of commands that run outside the sandbox. Since the week of December 7–11, 2026, admins can prevent people from adding to that list. Anthropic announced the control in its December 12, 2026 changelog under the heading "Decide what runs outside the sandbox."